"Where do I even begin?" asks a developer whose hive-inspection analyst for beekeepers runs on a custom Messages API loop and installs Python packages as it works. The goal is Claude Managed Agents (beta), which replaces a hand-written loop with managed infrastructure.

Step one is an environment with the networking and runtimes that the agent needs. Step two ports the system prompt and tool selection to an agent definition. In Python:

```python
environment = client.beta.environments.create(
    name="hive-env",
    config={
        "type": "cloud",
        "networking": {"type": "limited", "allow_package_managers": True},
    },
)
agent = client.beta.agents.create(
    name="hive-analyst",
    model="claude-opus-5-6",
    system="You analyze hive inspection records.",
    tools=[{"type": "agent_toolset_20260401"}],
)
```

Both are created once and reused across sessions. The middle steps replace the loop with a session and its event stream, mount files, and handle custom tools. The last step is a test session, run before production traffic is pointed at the migrated flow. On Amazon Bedrock, parts of this migration don't apply as written.